After your retrieval code finds a passage, it has to go back to the Claude Messages API in a form that can be cited. In the Python SDK, build from the inside out: the passage becomes a `TextBlockParam`, which sits in a `SearchResultBlockParam` with a `source`, a `title` and citations switched on, since they are off by default. That result, alone or with other search results but never with other block types, is wrapped in a `ToolResultBlockParam` and sent in a `user` message.

```python
from anthropic.types import SearchResultBlockParam, TextBlockParam, ToolResultBlockParam

passage = TextBlockParam(type="text", text="Keys can be generated from the dashboard.")
result = SearchResultBlockParam(
    type="search_result",
    source="https://docs.company.com/api-reference",
    title="API Reference - Authentication",
    content=[passage],
    citations={"enabled": True},
)
block = ToolResultBlockParam(
    type="tool_result",
    tool_use_id="toolu_01A09q90qw90lq917835lq9",  # id of the tool_use block
    content=[result],
)
message = {"role": "user", "content": [block]}
```